# Questions About Your Data in Claude Cowork

**Does Cowork in the cloud upload my folders?** No. The folders stay on your computer. If a task running on Anthropic's servers needs a file, Claude fetches a copy of that single file.

**What becomes of those copies?** They are deleted when you delete the session, per Anthropic's data retention practices.

**Are my conversations used to improve Claude?** That depends on the "Help improve our AI models" setting, found in Settings > Privacy.

**Why does an older task show a banner saying it runs only on this computer?** On Pro, Max, and Ultra plans, new tasks began running in the cloud on October 6, 2026. Tasks started on the computer before then remained local so that they could be finished, and each received that banner. Scheduled tasks created on the computer did not remain local, as they moved to the cloud automatically.

**How do I get a copy of all my Cowork data?** On the desktop home, find the card and select "Export your Cowork data."

**Can I continue one task in Claude Code?** Yes. Select "Download task data" inside the task, unzip what you receive, and open the resulting folder in Claude Code. Running `/port-task-data` there picks the work up with its context.

**How do I separate work use from home use?** Sessions and files live with a Claude account, so keep one account for work and another for home. Claude doesn't support shared logins.